**Sequence: How the product-legal Cold-Start Interview Ends**

Once the cold-start-interview skill of the product-legal plugin (Anthropic's claude-for-legal repository) has written the user's practice profile, it gives Claude an offer to make before closing and five numbered steps.

**The offer.** Claude asks, "Want to see what I can help with?" A yes brings up a tailored list of three commands:

- `/product-legal:launch-review` takes a product requirements document (PRD) and returns a review memo measured against the user's review framework and risk calibration.
- `/product-legal:is-this-a-problem` triages a Slack question quickly as fine, needs a real look, or stop.
- `/product-legal:marketing-claims-review` checks copy for claims needing substantiation, comparatives, superlatives and promises the product can't keep.

The list ends with a recommended starting point: run `/is-this-a-problem` on one product manager question the user has already answered, and compare the result with the user's own calibration. Claude skips the offer when the user named a concrete first task during the interview.

**Step 1.** Claude shows the calibration table, built from past launch reviews, and asks whether it matches the user's sense of what blocks and what doesn't.

**Step 2.** Claude prompts for a research connector ahead of the first launch review. Citations are all flagged as unverified without a research tool and are verified against a current database with one. The path in Cowork is Settings → Connectors; in Claude Code, authorization happens when a skill prompts for it.

**Step 3.** Claude proposes a first pass on this week's launch calendar.

**Step 4.** Claude offers the launch-watcher agent, which watches the launch tracker and flags anything that looks likely to need review.

**Step 5.** Claude explains how the configuration can be changed.